To define or edit the settings that new Claude Platform workspaces must follow under Enterprise Frontier Safeguards (beta), work from the organization view rather than a single workspace. In the Claude Console, go to platform.claude.com/data-controls/retention, which is the Data retention page, and choose **Organization** at the top. There you will find the setting named **Policy for new workspaces**.